**Git shows her Claude Code commits, analytics shows nothing**

*One of my engineers clearly commits through Claude Code every day, yet the Claude Code Analytics API has no record for her. She signs in with her seat on our Team plan. Bug?*

That's expected behavior. When a person signs in to Claude Code with a Claude subscription plan, such as Pro, Max, Team, or Enterprise, the usage is attributed to their claude.ai organization. The Claude Code Analytics API doesn't return it, because it tracks only Claude Code usage on the Claude API.

Changing request parameters won't bring her records in. For a Team plan seat, look at the Analytics dashboard in claude.ai, which is available on Team and Enterprise plans, or set up OpenTelemetry export, which works on any plan.